**Letting Claude work with your systems directly**

Claude can do more in Claude Cowork when it works directly with the systems a person already uses. The user decides which tools are included and controls the permissions and access. The mechanism is the connector, added once for every tool Claude should use, so a finance user who wants Claude to work with two tools adds two connectors.